"Which model are you?" is a question an application can prepare Claude to answer correctly. Supply the facts in the prompt, using the name of the model actually in use. This Python SDK call does so for Claude Opus 5.6 through the `system` parameter:

```python
client = anthropic.Anthropic()

message = client.messages.create(
    model="claude-opus-5-6",
    max_tokens=1024,
    system="The assistant is Claude, created by Anthropic. The current model is Claude Opus 5.6.",
    messages=[{"role": "user", "content": "Which model are you?"}],
)

print(message.content)
```

Those two sentences are the sample prompt for model identity.